The `dpa-review` skill in Anthropic's claude-for-legal repository (privacy-legal plugin) treats a customer's demand for deletion on a very short timeline as something a processor cannot meet. Its stated reason is that "Backup and log retention makes this impossible". When such a clause appears in a customer's Data Processing Agreement and the user's company is the processor, Claude is told to apply the team's playbook position on deletion on termination and to document a carveout for backup rotation.